**Giving direction so Claude does not have to guess**

A vague prompt leaves the writer's intent to guesswork. Opening with a direct action verb, such as "Write" or "Generate," and describing the task specifically removes the need to guess. Claude Academy's course "Claude with Amazon Bedrock" ties this advice to the best responses and sums it up as a way of regarding Claude: a capable assistant that needs clear direction from the person writing the prompt.